# Migration note: moving an existing breakpoint from 5 minutes to 1 hour

A team running a Claude Messages API chat product finds that users often go quiet for longer than 5 minutes but usually return within the hour. That is a recommended case for the 1-hour prompt cache, which carries an additional cost. The edit adds a `ttl` (time to live) field to a cache breakpoint, the content block that carries `cache_control`:

```json
"cache_control": {"type": "ephemeral", "ttl": "1h"}
```

Three rules affect the rollout.

**Order of breakpoints.** One request may hold both 1-hour and 5-minute cache controls, provided that longer TTLs come first. If the team upgrades only some breakpoints, it has to upgrade the earlier ones, because a 1-hour entry must sit ahead of every 5-minute entry.

**Entries written before the change.** Some conversations still have live entries that were cached with the 5-minute TTL. A request that reads such an entry restarts its 5-minute lifetime, and this holds even when the request now says `"ttl": "1h"`.

**Hits that do not count as reads.** For requests with mixed TTLs, the Claude API bills cache read tokens up to the last cache hit, a position called `A`. A hit on an entry cached with a 5-minute TTL is left out of `A` when a 1-hour `cache_control` block later in the prompt is a cache miss.

During the rollout, the `cache_creation` object in `usage` separates writes into `ephemeral_5m_input_tokens` and `ephemeral_1h_input_tokens`, which shows how much of each kind a request produced.